Tokens minted for another organization can carry your gateway's audience, so the audience check does not keep other organizations out of the Claude Tag Custom Gateway sample. What does is the subject check on `sub`: an exact pin or an `organization_principals` entry for your own organization. One optional feature goes around this barrier because it never looks at the agent's organization. That feature is the channel-based agent mapping; the sample lists it as a deliberately accepted limitation and recommends subject pins instead.